In two Claude Code setups, a repository's own settings are unable to switch off the user's hooks, and are equally unable to enable or disable plugins. Claude Code 2.1.323 set this limit on November 12, 2026. The first setup is a VS Code session opened in a folder that is untrusted. The second is a self-hosted runner operating under `--trust-workspace false`.